The clinical-trial-protocol skill in Anthropic's anthropics/healthcare repository tells Claude what storage details belong in protocol Section 6.3. A temperature range is specified, with examples "Store at 2-8°C", "Room temperature 20-25°C" and "Frozen -20°C". Also required are light protection if the product is light-sensitive, humidity considerations, the storage location, shelf life, beyond-use dating after reconstitution, and stability data supporting the conditions. Section 6.3 further covers checking expiration before dispensing, the use window after preparation, and procedures for temperature excursions.